Updating the Claude mobile apps addresses one of two URL-related search cases on Claude Enterprise with a customer-managed encryption key (CMEK). Moving Claude for iOS to 1.260916 or later and Claude for Android to 1.261123 or later keeps chat search terms out of the request URL. The second case is separate: search boxes that look items up by name, among them the search panel in the mobile apps' side menu, send the typed terms in the URL. Those terms might be recorded in logs outside your key.